A creative professional deciding deliberately where AI belongs in their practice, while protecting what makes the work theirs, is served by Claude Academy's 5-hour "AI Fluency for creative work", with 8 lessons and 1 quiz. People who take a problem all the way to a shipped solution have a 3-hour option of 9 lessons and 1 quiz, "AI Fluency for builders". Scientists who want to approach their work in an AI-fluent way can take a beta course of 40 lessons lasting 3 hours, "AI Fluency for Scientists (beta)".